After moving active conversations in a patent-search assistant from `claude-fable-5` to `claude-fable-5-1`, a developer wants to know whether the swap counts as tampering with the history.

It does not. Preserved thinking on the Claude API runs two checks on a replayed `thinking` block. The prefix check asks whether the conversation before the block is unchanged, and the `model` field is not part of that record, so a switch by itself never fails it. A switch does trigger the model check, which asks whether the current model reads blocks from the model that produced them; its result is reported as `model_binding_mismatch`.

As of 2026-09-03, a model switch did not fail a request on the Claude API, whether `prefix_mismatch_behavior` was `"error"` or `"drop_block"`: a block the current model cannot read is dropped rather than rejected. The developer should track these cases separately from history edits.